One Claude Managed Agents setup script on Claude Platform on AWS can leave records in both CloudTrail categories. If it creates an environment, a memory store and a session, those three calls are Data events, as any environment work call would be. If it then creates a vault, adds a credential to that vault and creates a webhook, those calls are Management events, the type used for all vault, vault credential and webhook routes.